**Briefing: the PostVisit AI session at Code with Claude**

*Subject.* Code with Claude, on claude.com, includes a session on PostVisit AI and on how a practicing cardiologist built a working patient follow-up platform in 7 days.

*What was built.* The session listing says that the cardiologist built clinical workflow tools of two kinds, pre-visit tools and post-visit tools.

*How Claude was used.* Claude held two roles in the project. It was the cardiologist's coding partner, and it was also the AI embedded in the tools themselves.

*Scope.* The session covers what its listing calls the "full loop from clinical frustration to shipped software." The story therefore starts with a frustration in clinical work and ends with software that shipped.

*Further topics.* Three more subjects are listed alongside the account of the build. The first is EHR integration, where EHR stands for electronic health record. The second is HIPAA, the Health Insurance Portability and Accountability Act. The third is an argument that the session makes about the engineering profession, which the listing words as "why engineers matter more, not less."